`stop_reason` on the message from `finalMessage()` should be checked after every turn of a streaming beta tool runner in the Claude TypeScript SDK. Three cases need attention: `max_tokens` on a turn with a `tool_use` block, `refusal`, and `schema_enforcement_failed`. Releases of `@anthropic-ai/sdk` before 0.121.0 run that turn's tools anyway, so the application's check is what stops them.

```typescript
const message = await messageStream.finalMessage();
const hasToolUse = message.content.some((b) => b.type === "tool_use");
const mustStop =
  (hasToolUse && message.stop_reason === "max_tokens") ||
  message.stop_reason === "refusal" ||
  (message.stop_reason as string) === "schema_enforcement_failed";
```